**Can I rebuild my script's download history from the Activity Feed?**

*I lost the logs of a job that fetches plugin zips through the Claude Enterprise Plugins API. The Compliance API Activity Feed should have each fetch, right?*

It won't give you a dependable history, for two reasons. Downloads of an organization-owned plugin's archive are never recorded on the Activity Feed, so that part of your job left nothing there. For a member-owned plugin, a download can appear as a `claude_plugin_archive_accessed` event, but the Plugins API returns the files even if the feed records nothing, so some of those fetches may be missing as well. Treat any events you find as a partial picture. If you need the full list next time, have the job log each plugin ID and version ID as it downloads.